Kwame's team moved him to a new organization last week, and he has signed in to Claude Code with it. Reopening a half-finished database migration conversation, he has to decide which sign-in to carry on under.

The dialog reads "This session belongs to another organization", a variant of "This session belongs to another account". It appears because his sign-in changed after the conversation started. He chooses from the options it offers:

- **Change login** leads back to the original sign-in. He logs in to the account and organization in the **Started as** row.
- **Copy to … and continue** keeps his current sign-in and works in a copy of the conversation.
- **Continue, and don't ask again** keeps his current sign-in and works in the original conversation, and also lets his other sessions from the original sign-in share their history with no dialog.

Staying on the current sign-in gives that account the history, including files Claude read.